A tracked regulatory gap can be given the status risk-accepted instead of being closed. In the Regulatory Counsel plugin (`regulatory-legal`, part of Anthropic's claude-for-legal repository), that status change comes with a record: Claude notes the risk-acceptance rationale and the acceptor who took on the risk. The way to request it is to run the plugin's open gaps tracker with the accept argument and the gap's identifier:

```
/gaps --accept GAP-ID
```